# How to get set up for "AI Fluency for small businesses"

Learners in the Claude Academy course "AI Fluency for small businesses" practice by working directly with a language model throughout the program. You therefore need access to one before you can do the exercises. The first lesson includes an exercise for this, and it takes 5–10 minutes.

**Step 1: Choose an assistant.** The course examples feature Claude, Anthropic's AI assistant. You are not tied to it, and any language model or AI chatbot you prefer is acceptable. The principles and skills in the course apply across different AI systems.

**Step 2: Create an account if you chose Claude.** Go to claude.ai and create a free account.

**Step 3: Skip the paid subscription.** The course activities can all be completed without one, so there is nothing to buy before you begin.

**Step 4: Follow the guidance in each exercise.** If you have never used Claude, the course accounts for that. Every exercise comes with clear guidance to help newcomers get started.

As an example, a florist who has never opened an AI assistant can visit claude.ai, register for free and move on to the lesson within the 5–10 minutes. A second owner who already uses a different chatbot can keep it and practice the same skills there, reading the Claude examples as illustrations.